A slightly ambiguous search query can be handled without interrupting the user, because Claude can return results that cover more than one reading of it. A query that is clear enough to yield useful results needs no follow-up either. These are the two conditions listed under "Do NOT ask for clarification when" in the `search-strategy` skill, which plans multi-tool searches for the enterprise-search plugin in the anthropics/knowledge-work-plugins GitHub repository.